**How many agents a dynamic workflow aims for in Claude Code**

Fewer than 15 agents is the target of the medium size guideline, which Claude Code 2.1.219 made the default for dynamic workflows. The figure is advice about size, and it can be changed in two places. One is the Dynamic workflow size row in `/config`, which offers other sizes and an unrestricted choice. The other is any settings file, and using it hides the `/config` row for as long as the file sets a value. The key for that, also new in 2.1.219, is `workflowSizeGuideline`.